`input_transformations` is an array that appears in Claude Messages API streams under the `thinking-binding-controls-2026-08-01` beta header. With that header set, the `Message` object inside the opening `message_start` event carries the array. If a server-side fallback happens mid-stream, the final `message_delta` event carries `input_transformations` again, this time holding the entries of the model that served the response.